A Redshift Data API session, the reusable connection identified by a `SessionId`, has limits set out in the redshift-api skill of Anthropic's claude-tag-plugins repository. It times out after `SessionKeepAliveSeconds` of inactivity, at most 24 hours, and has a hard 24-hour lifetime after which in-progress queries are killed. It runs one query at a time, so the previous statement must finish before another is submitted with the same `SessionId`. No explicit close action exists; a caller just stops using it. Going beyond 500 sessions per cluster or workgroup returns `ActiveSessionsExceededException`.